**Estimating eval spend on Bedrock or Vertex**

An app that reaches Claude through Bedrock, Vertex or some other provider should not be costed from the first-party Claude API price table. Before quoting the cost of an eval hill-climb, the repeated rerun of a fixed eval, establish who serves the model and find that provider's rates. Note as well that tokens read from cache cost far less than base input tokens, with the exact price depending on the model. What multiplies the token counts is the provider's own per-token pricing.